**`ANTHROPIC_CUSTOM_MODEL_OPTION_NAME` and `ANTHROPIC_CUSTOM_MODEL_OPTION_DESCRIPTION`**

`ANTHROPIC_CUSTOM_MODEL_OPTION_NAME` sets the display name of the custom model entry in Claude Code's `/model` picker, the entry added by `ANTHROPIC_CUSTOM_MODEL_OPTION`. When the name is unset, the entry shows the model's name if Claude Code recognizes the ID, and the model ID otherwise. `ANTHROPIC_CUSTOM_MODEL_OPTION_DESCRIPTION` sets the entry's description, which defaults to `Custom model (<model-id>)`.

```bash
export ANTHROPIC_CUSTOM_MODEL_OPTION_NAME="Gateway model"
export ANTHROPIC_CUSTOM_MODEL_OPTION_DESCRIPTION="Served through our gateway"
```